Running `which tmux` in a shell on macOS, Linux, or WSL confirms whether tmux is installed and reachable through PATH. iTerm2 users have two things to verify: that the `it2` CLI is present, and that iTerm2's preferences have the Python API turned on. These checks diagnose missing teammates (the separate Claude Code instances under a lead session) when a user has explicitly asked for split panes in Claude Code's experimental agent teams feature.